**Q: Partway through a long resumed turn I got `refusal`. The response still has a tool call and some half-finished text. What can I do with those?**

Neither one is usable. In Resumable Messages (the Claude API beta that spreads one assistant turn over several requests, header `resumption-2026-10-08`), a response whose `stop_reason` is `refusal` comes with two restrictions.

First, don't run its tool calls.

Second, don't show the output of the block that was cut off. At other stops, an app may display such partial output, reading it from `incomplete_content` or from the block's stream events. A refusal is the single stop excluded from that. Put a `refusal` check ahead of both your tool runner and your partial-text display. Refusals and server-side fallback also have their own rules under Resumable Messages.